**How to ship a Zoom Windows Meeting SDK build without signing or version errors**

These steps follow the Windows troubleshooting guide in the partner-built Zoom plugin (`anthropics/knowledge-work-plugins`), which covers SDK v6.7.2.26830.

1. **Exclude the protected files from signing.** Re-signing these files, or adding a new signature to them, is the root cause of error code `105035` when the SDK runs. Eight files are protected: the executables `CptControl.exe`, `CptHost.exe`, `CptInstall.exe`, `CptService.exe` and `aomhost64.exe`, and the libraries `CptShare.dll`, `zzhost.dll` and `zzplugin.dll`. Skip them during the build and deployment process.

2. **Take a persistent 105035 to the forum.** If the error still appears although nothing was re-signed, the guide directs developers to the Zoom Developer Forum at devforum.zoom.us.

3. **Confirm which SDK version is in the build.** Check `SDK/x64/version.txt`, or open the properties of `sdk.dll` and read the Details tab.

4. **Respond to version errors by updating.** Error 102011 means that the client version is lower than the minimum required, and error 102012 means that it is higher than the maximum allowed. The guide gives one solution for both: download the latest SDK.

5. **Handle 102014 separately.** Its number is close to the version errors, but it means that the conference token has expired. The remedy is a new token.